A woman who sells handmade ceramics online runs ads on several platforms and wants to know whether Claude can help with all of them through one add-on instead of separate tools. The Claude marketplace on claude.com lists a plugin called Adspirer Ads & Performance Marketing Agent that fits her question. Its listing describes it as a PPC (pay-per-click), paid social and retail media agent for ad management, optimization and reporting. The ad platforms it names are Google Ads, Meta, TikTok Ads, LinkedIn, Amazon, Bing, Walmart and ChatGPT Ads, and it adds GA4 (Google Analytics) and Search Console. She can compare that list with the platforms she uses, then select "Add to Claude" on the plugin's marketplace page.